# Decision guide: should the compiler run inside the translation loop?

The Claude Code Migration Kit, a set of prompts, templates and scripts for large-scale language migrations with Claude Code, settles this question by cost. The kit calls a checking tool such as a compiler or typechecker a referee, and its principle is that "every referee has a price, and the price decides its position."

**If the target's build is expensive, keep the compiler out of the loop.** This is the default in the kit's `settings.json`, whose deny rules block compiler commands for the translating agents. The kit gives two reasons:

- *The cheap reason* is machine load. An expensive build run independently by 64 agents "turns the machine into a space heater."
- *The important reason* is what agents aim at. The contract of Step 3 is "drafts don't need to compile." According to the kit, an agent that is able to compile begins to optimize for the compiler rather than for the rulebook (RULEBOOK.md) that it is meant to follow. It plays safe and translates less.

On this path, compilation waits for Step 4. One survey-build script invokes the compiler once per round, and the resulting list of errors is delivered as a machine queue.

**If the target's typecheck is cheap, move it into the loop.** The kit names `tsc` and `go vet` as examples. In that case its advice is to delete the compiler deny rules from `settings.json` and run the typechecker inside the loop.